**I use Claude Code in fullscreen mode and hate reaching for the mouse. Can I highlight output or follow a URL from the keyboard?**

Yes, both became possible in the week of December 14–18, 2026. Start at an empty prompt in Claude Code's fullscreen mode and press Shift+Left. That gives you a cursor from which you can select text. When the cursor sits on a link, press Ctrl+] and the link opens. The empty prompt is part of the condition for the Shift+Left shortcut, so clear anything you have typed before pressing it.